**Q: Here's an odd one. Sometimes Claude Code begins a turn on its own, like on a resume, and I send messages while it's running. It seems to take them into account, but can my TypeScript host confirm which ones it picked up?**

It can on Claude Agent SDK for TypeScript 0.3.265 or later. That release added `user_message_uuid` and `user_message_uuids` to turns that Claude Code started itself, with a resume as the example. The fields appear on the first reply and on the result of such a turn. They name the messages you sent that the turn picked up while it was already underway. Check those two places and match the IDs against the messages your host sent.